The `description` field in a Claude Code skill's SKILL.md frontmatter is called crucial by the `example-skill` template in Anthropic's claude-plugins-official repository. The reason it gives is that the field "tells Claude when to invoke the skill." The template advises putting three things in a description: specific trigger phrases users might say, keywords that indicate relevance, and the topic areas the skill covers.